**Statistical Considerations in the NIH/FDA protocol template**

Anthropic's GitHub repository anthropics/healthcare contains a Claude Code skill called clinical-trial-protocol, and one of that skill's assets is the file FDA-Clinical-Protocol-Template.md. The file is a suggested protocol format for Phase 2 and 3 clinical trials funded by the National Institutes of Health (NIH) and conducted under a Food and Drug Administration (FDA) Investigational New Drug (IND) or Investigational Device Exemption (IDE) application. Its Section 9, Statistical Considerations, includes 9.2 Sample Size Determination, 9.3 Populations for Analyses and 9.4 Statistical Analyses. Under 9.4 sit subsections such as 9.4.1 General Approach and 9.4.2 Analysis of the Primary Efficacy Endpoint(s).

These parts answer three questions in order. The first is how many people the trial needs. Section 9.2 asks for the number of participants to recruit, screen and enroll so that the study has adequate power to test its key hypotheses, together with all the information needed to validate the calculations and to judge whether enrolling and following that many participants is feasible.

The second question is whose data will be analyzed. Section 9.3 has investigators clearly identify and describe each analysis dataset and the participants it includes. Its guide list, which is not exhaustive, names Intention-to-Treat, Modified Intention-to-Treat, Safety and Per-Protocol Analysis Datasets, plus other datasets that may be used for sensitivity analyses.

The third question is how the analysis will be done. As appropriate, Section 9.4.1 suggests describing how descriptive statistics will present categorical and continuous data, for example as percentages, means with standard deviations, median or range. For inferential tests, it suggests giving the p-value and confidence intervals for statistical significance (Type I error) and saying whether the tests are one- or two-tailed.